**Paying repeatedly for the same system prompt and tools**

An application whose Claude API requests all open with unchanged instructions and tool definitions is paying for that opening over and over. The fix is prompt caching, turned on in its automatic form first. If lots of unrelated conversations reuse the same opening, or if some parts of it are updated more often than others, the next step is to set an explicit cache breakpoint on the static portion.